# Triage Compared With Opinion: What `/ip-legal:fto-triage` Does and Where It Stops

A freedom-to-operate (FTO) opinion, as the `/ip-legal:fto-triage` skill describes it, requires a comprehensive search, full claim construction and element-by-element infringement analysis by registered patent counsel. The skill, which belongs to the ip-legal plugin in Anthropic's claude-for-legal repository, produces something narrower: a first-pass triage memo. On most topics it may surface information, and it leaves the judgment to someone else.

| Topic | What the skill may do | What it does not do |
|---|---|---|
| Overall conclusion | Give a structured first look at potentially blocking patents | Issue an FTO opinion, ever |
| Meaning of a claim term | Where construction is dispositive, flag the term and both plausible constructions | Pick one construction |
| Validity | Note known PTAB (Patent Trial and Appeal Board) proceedings | Opine on novelty, obviousness, § 112, § 101, or enablement |
| New claims | Route the request to prosecution counsel | Draft patent claims |
| Damages | Leave the modeling to an expert | Assess damages exposure |

Claim construction means deciding what the words of a patent claim cover, and it is dispositive when the outcome turns on it. If one reading of a term would map onto the product and another would not, the memo shows both readings and goes no further.

The first row ranks above the others. The skill labels its refusal to issue an opinion the loudest guardrail in the whole ip-legal plugin. The row on new claims also reaches beyond this one skill, since the stated position is that the plugin as a whole "does not go there."